**Q: I'm new to Claude plugins. My question for SuperMe isn't really about fundraising or hiring. It's more "here's a situation at work, what would other people do?" Is there anything in the plugin for that?**

Yes. SuperMe, a plugin in the Claude marketplace, includes a skill named `ask-how-others-handle-this`. Its description says to use it whenever the user asks what to do, how to handle something, whether to do it, or how others have handled it in their business, work or career. Your question about a work situation fits that last case directly. The phrasing can be loose: the skill's description names casual questions such as "what do you think" and "should I" as enough for it to apply.